Some Claude Code revocations remove only what was delegated from a credential and leave that credential itself unrevoked. This is called a chain revoke, and the Claude Compliance API records the delegating credential's identifier in `delegating_jti`. When the credential is revoked along with its delegates, the identifier goes instead into `jti`, in canonical form. To tell whether the credential itself was revoked, check which of the two fields carries its identifier in the `claude_code_credential_revoked` activity.